**Building comprehension in K–2 through listening and talk**

To teach comprehension in K–2, the teacher reads the anchor text aloud after a 5-minute phonics review, pausing at planned points to ask oral questions that depend on the text. Every student then responds in an oral think-pair-share, where questions advance through general understanding, key details, vocabulary and simple inference. The class studies 2 Tier 2 words and co-constructs a written response using them. A single comprehension question, oral or simply written, is the exit ticket. The Claude for Teachers skill `k12-lesson-plan-creation` gives this as the typical arc of Lesson Type B, Comprehension via Read-Aloud.